"Tools Anthropic provides" is a group of three lessons in the Claude Academy course "Tool use with the Messages API". "Code execution: Claude runs the code it writes" covers the code execution tool. "Web search: Answers from the sites you trust" covers web search. "Computer use: Automate desktop software with no API" covers computer use, which the course presents for desktop software that lacks an API.